# Checklist: before you deploy Claude Code managed settings to computers that run Cowork

Local Cowork sessions in Claude Desktop, called Cowork (local mode), run Claude Code on the member's computer and read the Claude Code managed settings stored there. Three of those settings change what a member can do in a task. Review each one before rollout.

- [ ] **Is `allowManagedPermissionRulesOnly` in the settings?** If it is, list the folders that members connect to Cowork and add allow rules for them. Until those rules exist, Claude is unable to write to connected folders in any task that asks before edits.
- [ ] **Is `disableSideloadFlags` set?** Find out whether members depend on plugins in Cowork. While the key is set, tasks get no plugins from Claude Desktop.
- [ ] **Are `sandbox.enabled` and `sandbox.failIfUnavailable` both going to Windows computers?** On Windows, that combination makes Cowork tasks fail with the error "Sandbox required but unavailable".

Finish with one check in a different place. The Claude Desktop policy is a separate set of settings, installed as a configuration profile on macOS or as registry values on Windows.

- [ ] **Does the Claude Desktop policy set `requireCoworkFullVmSandbox` to `true`?** In that case Claude Code runs inside Cowork's virtual machine and doesn't read the computer's managed settings. The three settings above no longer affect Cowork, and `cleanupPeriodDays` is the only Claude Code managed setting that still does. Omit the key if you rely on managed settings to control Cowork.